`ACTIONS_ID_TOKEN_REQUEST_URL` is the runner environment variable holding the endpoint from which a GitHub Actions job requests OIDC identity tokens. The endpoint remains valid for the entire job, while each token that it issues expires roughly 5 minutes after issuance. A job using Workload Identity Federation to authenticate to the Claude API can therefore call it again at any point to get a fresh token.